**How did Sett decide on Claude instead of another model? Did they just go with a hunch?**

The choice came from comparative testing against other leading models. Sett, which builds playable ads for mobile game studios, created an internal metric called the "Last Mile," which measures how much human work remains after the AI completes its portion of a task. Yoni Blumenfeld, Sett's CTO and Co-Founder, said in Anthropic's case study: "In our comparative tests against other leading models, Claude demonstrated a superior ability to handle our creative coding tasks." He added, "Our 'Last Mile' metric confirmed that Claude's output required the least amount of refinement to reach a finished state." Sett's core model in that case study was Opus 4.5.